Multiple text blocks can appear in a single Claude API response once citations are enabled on the request's documents. Each block can hold a claim made by Claude along with a list of citations supporting it, and each citation references a specific location in a supplied document. Parsing code should go through all of the text blocks and be ready for a list of references on each, rather than assume one block of prose.